The working folder for a vendor renewal in Claude Cowork holds four things: the current agreement, the renewal proposal, the usage export, and the comparable quotes. Cowork diffs the two contracts there, then writes the redline table and the negotiation brief back next to them. An example folder, `Procurement / Northwind-renewal-2026`, contains `Northwind-MSA-2024-signed.pdf`, `Northwind-renewal-proposal-2026.pdf`, and `usage-and-comparables.xlsx`.